# Handoff guide: when a Claude Tag credential fix leaves the API

Automation built on the Claude Tag API (beta, Claude Enterprise organizations) sometimes reaches a change that a person must finish in claude.ai. Three such points arise while working on a Bundle's credentials.

**The credential itself is read-only.** An update or a delete returns status `400` with `credential_read_only`:

```text
the credential is read-only; it is changed in claude.ai
```

Pass the intended change to someone who can make it there.

**A blocking domain entry was found, but the API won't change it.** This follows `credential_host_restricted`, which means that a domain entry blocks one of the credential's hosts or its token endpoint. Before handing off, confirm that the host is needed, since an unneeded host can simply be dropped. Then list the Bundles, read their domain entries and locate the matching block entry, remembering that entries requiring approval are shown as block entries. Change the entry only when it is safe to lift the block wherever its Bundle applies. The edit leaves only the hosts that must stay blocked and replaces any wildcard that covers yours. With no hosts left to block, delete the entry. If the API refuses the change, make it in claude.ai.

**No blocking entry was found.** The API's list leaves out Bundles that Claude Tag manages, so an empty search doesn't show that the entry is absent. Check claude.ai. If the entry isn't visible there, the next contact is your Anthropic account team.